Google's documentation for Enterprise Frontier Safeguards (EFS) supplies two things to customers on Google Cloud's Agent Platform: the supported models and the steps to enroll. It is located at https://docs.cloud.google.com/gemini-enterprise-agent-platform/models/partner-models/claude/enterprise-frontier-safeguards. EFS is in beta, and access plus the setup guide come separately from the Anthropic account team. Coverage extends only to the endpoints and models that the setup guide lists.